A news-summarizing app uses several Claude models, and its developer wants to see how many tokens each model consumed on each day of the first week of September.

The beta Usage and Cost Analytics API returns this in one Python SDK call. `time_bucket_width="1d"` splits the range into daily UTC buckets, and `group_by=["model"]` splits each day by model.

```python
client = anthropic.Anthropic()

rows = client.beta.organization.analytics.usage.list(
    starting_at="2026-09-01T00:00:00Z",
    ending_at="2026-09-08T00:00:00Z",
    time_bucket_width="1d",
    group_by=["model"],
    limit=10,
)

for row in rows:
    print(f"{row.starting_at} {row.group.model}: {row.usage.total_tokens}")
```

The client reads its key from `ANTHROPIC_API_KEY`: a Console Admin API key for a Claude Console organization, or a `read:analytics` key for Claude Enterprise. The result has one row for each model and day that has usage, ordered with the largest `total_tokens` first. `limit=10` is the page size, and the loop fetches further pages on its own.